**Claude Code warning: "this workspace has not been trusted"**

"this workspace has not been trusted" is a Claude Code configuration warning. It means the project's `.claude/settings.json` or `.claude/settings.local.json` contains `permissions.allow` rules or `permissions.additionalDirectories` entries that Claude Code found and did not apply. The reason is that allow rules from project settings require workspace trust. `deny` and `ask` rules aren't affected. The count, setting name and file in the message vary with your configuration:

```text
Ignoring 2 permissions.allow entries from .claude/settings.local.json: this workspace has not been trusted. Run Claude Code interactively here once and accept the trust dialog, or set projects["/Users/you/project"].hasTrustDialogAccepted: true in /Users/you/.claude.json.
```